**Compacting worked, but the very next request says `compaction` isn't a valid content block type. I only need the beta header for the summarize call, don't I?**

You need it on more than that call. On-demand compaction on the Claude API requires `compact-2026-09-04` on the summarization request and on every later request that includes the returned `compaction` block. In the Python SDK, pass this to `client.beta.messages.create`:

```python
betas=["compact-2026-09-04"]
```

The symptom depends on where the header is missing. On the compaction request, the 400 says the parameter `requires anthropic-beta: compact-2026-09-04`. On a later request carrying the block, you get a 400 validation error saying `compaction` is not among the expected content block types. That second message never names the header, but adding the header is the fix.